# Design note: Claude Code plugins where the git host is unreachable

**Context.** Some machines run Claude Code with no route to the git host of their plugin marketplace, the catalog that plugins are installed from.

**Observed behavior.** For a marketplace with auto-update on, Claude Code checks the git host for new commits in the background in each session. If the check can't reach the host, Claude Code tries to clone the marketplace again. Offline, that clone also fails, so the failed refresh repeats in every session. The existing checkout of the marketplace stays in place through these failures.

**Option A: keep the existing checkout.** Set this variable so that Claude Code skips the re-clone and goes on using the checkout it has when the check can't reach the host:

```bash
export CLAUDE_CODE_PLUGIN_KEEP_MARKETPLACE_ON_FAILURE=1
```

```powershell
$env:CLAUDE_CODE_PLUGIN_KEEP_MARKETPLACE_ON_FAILURE = "1"
```

The first form is for Bash or Zsh and the second for PowerShell. The skip has a precondition: the checkout must already contain `.claude-plugin/marketplace.json`. A marketplace that was never cloned, or whose clone stopped partway, still gets a clone attempt. This option therefore requires adding the marketplace once while online.

**Option B: seed the plugins.** For a fully offline deployment, pre-populate the plugins directory at image build time with `CLAUDE_CODE_PLUGIN_SEED_DIR`.

**Decision.** Machines that can be online once to add the marketplace use Option A. Fully offline images use Option B instead, because they never get the first successful clone that Option A depends on.